**Annotated snippet: a Python client factory for Linked billing customers**

An app on Linked billing (Claude Platform OAuth, beta) can call Claude with a customer's OAuth access token in place of its operator service account's credential. This factory for the Anthropic Python SDK refuses to build a client in the two situations where Anthropic could bill the app instead of the customer.

```python
import os

import anthropic


def client_for(customer_access_token):
    if not customer_access_token:
        raise RuntimeError("No token found for this customer")
    if "ANTHROPIC_API_KEY" in os.environ:
        raise RuntimeError("Unset ANTHROPIC_API_KEY first")
    return anthropic.Anthropic(auth_token=customer_access_token)


message = client_for(token).messages.create(
    model="claude-opus-5-6",
    max_tokens=1024,
    messages=[{"role": "user", "content": "Hello, Claude"}],
)
```

**First check.** A failed lookup must stop the code before a client exists. Handed a null token, the SDK might fall back to your own credential, and the charge would be yours.

**Second check.** `ANTHROPIC_API_KEY` should be unset wherever a customer's token is used. The `ant` CLI, and SDK clients that read the token from `ANTHROPIC_AUTH_TOKEN`, send the key instead of the token when it is present.

**The constructor.** `auth_token` is the client's authentication token, and it is the only billing input in this call. On `/v1/messages` and `/v1/chat/completions` the token alone selects who pays, so the request carries no `billing_policy` and no `anthropic-user-profile-id` header.

**Limits of the returned client.** Its token works on those two endpoints, on `/v1/messages/count_tokens` and on the Models endpoints, and nowhere else. Requests run in the workspace set as your app's default. Archiving that workspace revokes every token in it, including the one this client holds.